Amara administers Claude Code for a consulting firm. She switched off usage reporting from the claude.ai console and considered the task finished. Then a consultant mentioned that he points Claude Code at a different endpoint with a line in his shell profile, and she wondered whether her policy covered him.

It may not. Amara set `DISABLE_TELEMETRY` only in server-managed settings, the policy Claude Code fetches from the claude.ai console or a gateway. Some sessions skip those settings and can go on sending telemetry, for example when a developer sets a custom `ANTHROPIC_BASE_URL` in the shell or in user settings.

The fix is a second delivery to the machines themselves, through MDM or a managed settings file containing `{ "env": { "DISABLE_TELEMETRY": "1" } }`. On the firm's Macs, that file is `/Library/Application Support/ClaudeCode/managed-settings.json`.